Clearing open items without review is reversible in the Compliance API's daily Security posture check: the placeholders, which are stand-in records, and the mismatches you resolve get reopened should the organization return a 200. To notice that return, you continue calling the Security posture endpoint for it. This treatment holds regardless of cause for an organization that stops answering, meaning one that gave a 200 and then a 404 on several runs in a row.